**Stronger grant proposals and literature reviews**

Grant proposals and literature reviews were the two research products Anthropic singled out in March 2025 as ones that could be made stronger. Its suggested method had three parts: looking across primary sources online, noticing trends as they emerge, and finding where the current literature has gaps. Anthropic counted this researcher workflow among the popular ways to use Claude's web search feature.